# Decision Guide: How Should Claude Code Start?

Four Claude Code CLI flags answer four different launch situations.

| Your situation | Command |
| :- | :- |
| You need the session behind a pull request | `claude --from-pr 123` |
| You want to resume under a new session ID | `claude --resume abc123 --fork-session` |
| You want an IDE connection at startup | `claude --ide` |
| You want the startup hooks and no conversation | `claude --init-only` |

**Choose `--from-pr` when the pull request is what you remember.** It opens the session picker showing only the sessions linked to that pull request. Besides a number, it accepts a GitHub or GitHub Enterprise PR URL, a GitLab merge request URL, or a Bitbucket pull request URL. The link between a session and a pull request is made automatically when Claude creates the pull request.

**Choose `--fork-session` when the original ID should not be reused.** It modifies a resume: pair it with `--resume`, which picks a session by ID or name, or with `--continue`, which loads the most recent conversation in the current directory. The resumed conversation gets a new session ID.

**Choose `--ide` when one IDE is available.** The automatic connection on startup is conditional. It happens if exactly one valid IDE is available.

**Choose `--init-only` when you don't want to talk to Claude at all.** Claude Code runs the Setup hooks and the `SessionStart` hooks and then exits without starting a conversation.